# What you write and what you read on `anthropic_rbac_group`

The schema of `anthropic_rbac_group`, the resource for RBAC (role-based access control) Groups in the public-beta Anthropic Terraform provider, has two arguments that a configuration can set and five attributes that are read-only.

| Field | Kind | Type | Meaning |
|---|---|---|---|
| `name` | Required | String | Name of the RBAC Group, not uniqueness-enforced |
| `deletion_protection` | Optional | Boolean | Whether Terraform refuses to destroy or replace the group |
| `id` | Read-only | String | ID of the RBAC Group |
| `created_at` | Read-only | String | RFC 3339 timestamp of creation |
| `updated_at` | Read-only | String | RFC 3339 timestamp of the last update |
| `role_ids` | Read-only | List of String | RBAC Role IDs attached to the group |
| `source_type` | Read-only | String | How the group was created |

On the writable side, `name` alone is enough for a valid block. In this minimal example, "Engineering" is only a sample value:

```terraform
resource "anthropic_rbac_group" "example_rbac_group" {
  name = "Engineering"
}
```

Among the read-only fields, `role_ids` needs the most care. It reports which roles are attached, but it offers no way to change them, since role attachment is managed in the admin settings and this API exposes it as read-only.

An empty list and `null` also mean different things for `role_ids`. `null` signals that role data was temporarily unavailable, so it says nothing about whether the group has roles. Retrying is the way to distinguish that case from an empty list.